**Q: I just wanted Claude to read a few things from one app, but the sign-in screen for my custom connector asked for a long list of permissions. Why so many, and do I have to accept?**

You don't have to accept. During authentication, Claude requests the permissions that the remote MCP (Model Context Protocol) server advertises, so the list can be broader than the tools you actually plan to use. The server can narrow that list. On your side, read what the server is requesting from the application before you approve anything. Limit the scopes, meaning the individual permissions, when that's possible. If the requested permissions seem unnecessary for what the connector does, deny access.